The prep doc from the `/pre-meeting` skill (Anthropic's Claude for Financial Advisors plugin) proposes a 30-45 minute agenda with time boxes. It also offers 3-5 talking points in plain English about the portfolio or markets, plus likely client questions with suggested framing. Personal talking points are kept in Relationship Signals instead. In the draft Action Items, an owner or due date that nobody has set reads "— confirm in meeting", never a name or date Claude assigned.